**Filling in the platform row of a design document**

An engineer at an aquarium-supply retailer is drafting a design for bulk product-description checks, and the template asks for maturity, hosting options, and what happens to stored data.

The design relies on workflow runs in Claude Managed Agents, where the server executes a program that an agent wrote to run many agents. The answers are these:

- **Maturity:** beta, with the beta header `managed-agents-2026-04-01`.
- **Platforms:** the Claude API, Claude Platform on AWS, and Claude Models on Google Cloud (Anthropic managed), each in beta.
- **Zero data retention (ZDR):** not eligible, except for self-hosted Managed Agents under Legacy ZDR.
- **Stored data:** sessions are stateful resources, so transcripts persist until the developer deletes them.

If the retailer doesn't want old test transcripts around, the design needs a deletion step.